**Q: I assumed Claude Fable 5.2 would know about more recent things than Fable 5.1, since the version number is higher. Is that true?**

The higher version number doesn't come with a later cutoff in this case. Claude Fable 5.2 and Claude Fable 5.1 were both trained on data up until June 2026, so they share the same knowledge cutoff (the date up to which a model's training data runs). The Fable model with an earlier date is Claude Fable 5, which was trained on data up until January 2026. For anything that happened after June 2026, both Fable 5.2 and Fable 5.1 may be unaware of it and may not give you accurate information.